`npm run dev` is the command that starts the Simple Chat App, the Claude Agent SDK chat demo in anthropics/claude-agent-sdk-demos. It launches the Express backend and the React frontend together. Installation comes first, with `npm install`:

```bash
npm install
npm run dev
```

The demo needs Node.js 18+ and the `ANTHROPIC_API_KEY` environment variable set with Claude Agent SDK credentials.